**My poller reads only recent time windows of the Compliance API Activity Feed and keeps missing cloud session deletions. What's going on?**

The activity in question is `ccr_session_deleted`, which records the deletion of a session in the cloud. After the Compliance API or your retention policy deletes the session's chat, it can take hours or days to show up. Its `created_at` is still the deletion time, so it can land in a window that you've already read.

Query older `created_at` windows again and deduplicate on `id` so that repeats aren't stored twice. One case produces nothing to collect: sessions deleted because a user deleted a scheduled task get no `ccr_session_deleted` activity.